**Four attributes for tool results as web_fetch URL sources**

Four nested attributes, named `all`, `except`, `none` and `only`, describe which tools' results supply URLs that a Managed Agents agent's web_fetch tool may fetch. The public beta Anthropic Terraform provider (`anthropics/anthropic`) exposes this identical set twice in its `anthropic_beta_agent` data source: once in the read-only block `client_tool_results` and once in the read-only block `server_tool_results`. The full paths for the first block are below, and the second block follows the same pattern.

```
tools.agent_toolset_20260401.configs.web_fetch.url_sources.client_tool_results.all
tools.agent_toolset_20260401.configs.web_fetch.url_sources.client_tool_results.except
tools.agent_toolset_20260401.configs.web_fetch.url_sources.client_tool_results.none
tools.agent_toolset_20260401.configs.web_fetch.url_sources.client_tool_results.only
```